Given a coding request with three parts, Claude Sonnet 5.5 might complete the first and then ask if it should continue. It might also seek approval for its plan or raise a question whose answer it could find alone. These early check-ins show up on agentic coding tasks when the model runs at `low` or `medium` effort. Before reaching for other remedies, try the task with a higher effort level.